**Questions and answers about the Anthropic Terraform provider**

*Where does the value of `organization_id` come from?*
It comes from Organization settings in the Claude Console. The argument belongs in the provider block, shown here with the string of zeros that the project's README uses:

```hcl
provider "anthropic" {
  organization_id = "00000000-0000-0000-0000-000000000000"
}
```

*Can the provider authenticate with an API key?*
Yes, as a fallback. A user who can use neither a workload identity federation profile nor a login through the `ant` CLI can put an Admin API key in the `ANTHROPIC_API_KEY` environment variable.

*Where are individual resources described?*
Each resource and each data source has its own reference page on the Terraform Registry. For the full documentation of the provider, the address is platform.claude.com/docs/en/cli-sdks-libraries/sdks/terraform.

*Which license covers the code?*
The project as a whole uses the Apache License, Version 2.0, but a file whose header names another license is an exception. The Mozilla Public License 2.0 applies to files that carry HashiCorp's copyright header. Files bearing the Go Authors' copyright notice include code adapted from the Go standard library, and that library is under a BSD 3-Clause license.